An engineering director must write selection criteria before his team compares AI model vendors for an in-product assistant. He wants to know what another company weighed and why.

Bubble, a no-code app development platform, evaluated multiple model providers before choosing Claude, and its Claude customer case study lists three priorities. The first was reasoning quality. Zachary Tessler, AI Engineering Lead at Bubble, called it "a top consideration" and explained: "It helps a user decompose complex and potentially ambiguous requests into discrete actions that address their query." The second was low latency, meaning quick responses, because the agent needed to keep pace with users building apps in real time. The third was user control: the team wanted the agent to surface its plan and let users approve changes before anything was applied.